**Why Claude Code still sees the old plan after an upgrade on claude.ai**

A person upgrades their subscription on claude.ai, returns to an open Claude Code session, and still gets `Claude Opus is not available with the Claude Pro plan`. The cause is the stored token: it carries the plan as it stood when the person signed in. The upgrade reaches the session only after re-authentication. When the Claude Desktop app is running the session, the error phrases this as `sign out and sign in again`. Otherwise the message points to two commands, run in this order:

```text
/logout
/login
```